A HIPAA or FERPA data-handling restriction that an organization has with Anthropic can explain OpenTelemetry spans that lack message text. The symptom is specific: Claude API spans reach your observability platform, yet they hold no prompts or responses. Consider such a restriction as a possible cause when this happens on a destination whose content mode is **Full content**.